**`cma-server-admin mint-key`**

`mint-key` is the subcommand of the `cma-server-admin` CLI that creates a new environment key for a self-hosted Claude Managed Agents environment. Pass the environment's ID to `-env`, and pipe in the server API key from `ANTHROPIC_API_KEY`:

```bash
echo "$ANTHROPIC_API_KEY" | ./cma-server-admin mint-key \
  -base-url http://127.0.0.1:8400 -env env_01595EKxaaTTGwwY3kyXdtbs -key-file -
```

The command prints the new key. It also prints the key's ID and expiry, which go to standard error. The local address assumes that a port-forward to the server is running.